A Claude Code user who wants to know which tools are context-heavy, whether memory has become bloated, or whether there are capacity warnings can get that information together with specific optimization tips from one slash command. These actionable suggestions were added in Claude Code 2.1.74, and the command that provides them is `/context`.